Code Review is a managed service that a Claude organization turns on for a chosen set of GitHub repositories. After it is enabled, Claude reviews the pull requests opened in those repositories. Its findings arrive in three forms: inline comments on the code, a summary written in the body of the review, and a check run named **Claude Code Review**.